**How should Claude work in channels with guests** is the claude.ai name for Claude Tag's guest policy, stored as `guest_policy` in the Claude Tag API (beta, Claude Enterprise organizations only). The policy covers every person in the channel, members included, for as long as a Slack guest is in it. Shared channels add an exception: where a channel is shared through Slack Connect or across an Enterprise Grid, the policy's guest restrictions can apply even if no guest is present.